Helen handles the budget for a five-person analytics consultancy on Claude's Team plan. A sixth colleague starts soon, and she needs to forecast how much of the firm's Claude API spending the subscription will cover.

The figure she wants is the Team plan's pooled monthly API credit. It is calculated from the seats on the plan each time credits are deposited, at $20 per Standard seat and $100 per Premium seat, up to a cap of $500 a month. Her firm has three Standard seats and two Premium seats, which yields $260 a month. Giving the new colleague a Premium seat raises the total to $360, and that increase applies to the next cycle's credits. The pool lands in the one Claude Console organization linked to the plan.